**Once the headline numbers are covered, how does Anthropic's earnings-reviewer plugin break the quarter down further? I'd like to see where the strength and weakness came from.**

That is the job of Step 6 in the workflow of the plugin's earnings-analysis skill, found in the financial-services repository. It analyzes performance four ways: by business segment (if the company has multiple segments), by geography (North America, Europe, China and so on), by product category, and by channel (retail, wholesale, e-commerce). The step identifies what outperformed expectations and what underperformed, and it looks at trends versus prior quarters. It also captures management's commentary on the outlook for each area.